# Decision guide: can you use a gateway bearer token in Claude Code?

`ANTHROPIC_AUTH_TOKEN` holds a bearer token. Paired with `ANTHROPIC_BASE_URL`, it authenticates Claude Code to an LLM gateway, the proxy your organization runs in front of the model provider. Work through these questions before relying on it.

**Do the machine's managed settings force a login?** If the administrator-distributed settings contain `forceLoginMethod` or `forceLoginOrgUUID`, the token can't be used, and neither can `ANTHROPIC_API_KEY` or `apiKeyHelper`. Claude Code says `This machine's managed settings require a first-party login`. It says `Administrator policy requires a Cloud gateway sign-in` when `forceLoginMethod` is `"gateway"` or `forceLoginGatewayUrl` is also set. You have two exclusive choices:

- Drop the gateway credential and use the sign-in that the managed settings require.
- Have the administrator delete `forceLoginMethod`, `forceLoginOrgUUID`, and `forceLoginGatewayUrl` from managed settings.

**Do you want fast mode?** Its availability check needs a claude.ai login or an API key. Given only a bearer token, Claude Code doesn't send the check, and `/fast` answers `Fast mode has been disabled by your organization` even when the organization has it enabled. Set `CLAUDE_CODE_SKIP_FAST_MODE_ORG_CHECK=1` alongside the token.

**Will you send reports with `/feedback`?** Behind a gateway the token doesn't count as an Anthropic credential, and the same is true of a key that isn't in Anthropic API key format. Claude Code then stores the report as an archive in `~/.claude/feedback-bundles/` and doesn't transmit it. Plan to attach that file to a support request or hand it to your Anthropic account representative.